`sessionId` is the parameter that identifies an exploratory testing session in TestDino's session tools. It takes two kinds of value: an internal ID, or a counter-style ID such as `SES-12`. The TestDino plugin's testdino-sessions skill, in the anthropics/claude-plugins-community repository, lists this among its important details, and the skill's description also says it "Accepts counter-style IDs like SES-12."